**Briefing for Print-on-Demand Sellers: Create Listing for Etsy and Printify**

Sellers who use Printify or print on demand have a dedicated skill in Create Listing for Etsy, a plugin in the Claude marketplace. The skill is called printify-listing, and it is intended for a seller who wants better listing text.

**What it writes.** For a Printify product, printify-listing produces three things: an Etsy title, 13 tags and a description.

**Where the text goes.** The skill puts the title, tags and description back on the product in Printify.

**How it differs from listing-from-photo.** The listing-from-photo skill in the same plugin begins with a product photo or a few facts. It also writes a title, 13 tags and a description, and it adds a category to make a complete Etsy listing. After approval, it saves that listing as a draft. A category and a draft appear in the description of listing-from-photo, whereas printify-listing is described as writing text and returning it to Printify.

**Where it sits in the plugin.** Create Listing for Etsy includes seven skills in total. Besides printify-listing and listing-from-photo, they are digital-listing, copy-a-listing, add-options-and-sizes, add-personalization and missing-facts-check. Of the seven, printify-listing is the one named for Printify.

**Example.** A seller has a printed mug set up as a Printify product and is unhappy with its wording. The fitting skill is printify-listing, which gives the mug a title, 13 tags and a description on its Printify product.